Greta, a student, runs Claude Code on a small, crowded server. One of her background sessions died before it had finished starting, and on her older version its row showed only a bare exit reason that gave her nothing to act on.

Agent view, the research-preview screen opened with `claude agents`, became more helpful here in Claude Code v2.1.199. A background session whose process exited before it finished starting on a low-memory host began showing this in its row status:

```text
possibly low memory — free some up and retry
```

If Greta sees that message on v2.1.199 or later, she should free some memory on the host and try the session again. The wording says "possibly", so it names a likely cause, not a certain one.